**Conversation history in Claude Desktop on 3P**

Conversation history in Claude Desktop on third-party (3P) lives on the user's device and nowhere else, with two exceptions. The first is SSH remote sessions, whose conversations the remote host also stores. The second is any export or copy that someone already made. Outside those cases, the device holds the only copy, so deleting that history can't be undone.